**Sticky routing: match, scope and duration**

Sticky routing, in the Claude API's server-side fallback beta, sends later requests that set `fallbacks` straight to the fallback model that answered earlier. Three limits define it:

- **Match:** the request starts with the same `system`, `tools` and messages, and names the same model.
- **Scope:** it covers one workspace.
- **Duration:** it lasts about 1 hour, counted from the latest request it served.